**Granted repositories in a Claude Tag channel**

The repositories granted to a channel are what scope Claude Tag's reach on GitHub. They take the place of allowed websites, the credential setting that decides which of an organization's systems Claude can call for other services. One exception applies to this scoping: git may still be able to clone public repositories that were never granted to the channel.